**Still signed in a week later**

Last week, the owner of a craft shop logged in to her wholesaler's site so that Claude could check an order. Today she starts a new task and notices that no password is requested.

That's how the built-in browser in Claude Desktop, the browser that opens beside the conversation, handles logins. They stay saved across sessions until she clears her browsing data or they expire. Anything she signs in to there is available to Claude in future Cowork sessions on that computer, which spares her repeated logins to the wholesaler.

The same persistence applies to every site, so she should be deliberate about which ones she signs in to, especially sites that handle money or personal information. The built-in browser comes with Claude Desktop for macOS, Windows, and Linux (beta) on Pro, Max, Ultra, Team, and Enterprise plans, unless an organization's owner has turned it off.